**Q: I'm about to connect the Claude Office add-in straight to AWS Bedrock, and this is my first time doing it. What should I have ready before I start the wizard?**

The setup wizard in Anthropic's claude-for-msft-365-install plugin, started with `/claude-for-msft-365-install:setup`, confirms three things with you on the Bedrock path. First, it needs your AWS account ID and a region with Claude model access, which is usually `us-east-1`. Second, it needs your organization's Azure tenant ID. You can find that in the Entra admin center or print it from the command line:

```bash
az account show --query tenantId
```

Third, the `aws` CLI has to be configured against the target account, because the wizard goes on to run `aws iam` commands there.